**Workshop script: CMEK in five minutes for a Claude Platform on AWS team**

*Open by expanding the acronym.* "CMEK is short for customer-managed encryption keys. Each word matters. The customer, meaning us, creates the key. We manage it inside our own cloud key service. Anthropic uses it to encrypt certain data at rest, which means stored data. In general the service can be AWS KMS, Google Cloud KMS, or Azure Key Vault."

*Ask everyone to open the Claude Console.* "Look at the sidebar. If it shows **Account managed by AWS**, you are on Claude Platform on AWS, and our key service is AWS KMS. There is a setup page written just for this product. The page titled AWS KMS is meant for Claude Platform and Claude Enterprise, so skip it. Whoever runs our setup must hold the Admin role."

*Ask the room what control of the key gives us, then confirm.* "There are three abilities. We can audit the key's use. We can rotate the key. We can remove Anthropic's access to it."

*Expect the question, "If we can rotate, can we also move to a different key later?"* "Those are separate things. Rotation is open to us because the key is ours. Replacing the attached key with another one isn't possible, and neither is removing it once it's attached."

*Expect the question, "Does everything move under our key?"* "It covers certain data. The product that we use decides what our key encrypts and what stays under Anthropic's key."

*Finish with assignments.* One person identifies who holds Admin, and another names the owner of the AWS KMS key.